**Q: Where does stuff that's different every turn go? Claude API, prompt caching on.**

At the end of the prompt, after the last `cache_control` breakpoint. A breakpoint's cache key is built from the exact bytes before it, so per-turn content placed ahead of a breakpoint would invalidate it whenever that content changes. Placed behind the final breakpoint, it stays out of the cached prefix. In request JSON:

```json
"messages": [{"role": "user", "content": [
  {"type": "text", "text": "<stable context>", "cache_control": {"type": "ephemeral"}},
  {"type": "text", "text": "<content that changes each turn>"}
]}]
```

The second block carries no marker. Values that change on every request, such as timestamps, UUIDs and random IDs, get stricter treatment: remove them or move them to the very end.